A warehouse shift lead relies on step-by-step lists inside tasks and on tags that sort work by type. Before linking an AI assistant to her team's task workspace, she wants to see whether it can handle both.

MeisterTask's listing in the Claude marketplace names the tools of the MeisterTask MCP server, the connector between a MeisterTask workspace and an AI assistant. Every listed tool name starts with the prefix `mt_`. The checklist and label tools, along with `mt_batch_execute`, are:

```
mt_batch_execute
mt_checklists_create
mt_checklists_list
mt_checklist_items_create
mt_checklist_items_update
mt_checklist_items_delete
mt_labels_create
mt_labels_list
mt_labels_update
mt_labels_delete
```

Checklists appear with create and list tools, and their individual items with create, update and delete tools. Labels appear with all four actions: create, list, update and delete. Her step lists correspond to the checklist tools and her tags to the label tools.